`"ttl": "1h"` selects a 1-hour TTL (time to live) for prompt caching in the Claude API. It is added inside the `cache_control` object, where `type` remains `"ephemeral"`. The value is the string `"1h"`. On a system text block in a Messages API request, the complete marker appears as follows:

```json
{"type": "text", "text": "<large shared prompt...>", "cache_control": {"type": "ephemeral", "ttl": "1h"}}
```